**Q: My understanding is that when an image in a deployment's opening message isn't embedded, the Anthropic Terraform provider's deployments data source gives me either an uploaded file's ID or a web address. Have I got that right?**

Yes. Besides `base64`, the `anthropic_beta_deployments` data source has two image source attributes, and each exposes one read-only String. `items.initial_events.user_message.content.image.source.file` has `file_id`, which is the ID of a previously uploaded file. `items.initial_events.user_message.content.image.source.url` has `url`, which is the URL of the image to fetch. The name `url` therefore appears twice in a row in the full path: first as the kind of source, then as the string inside it.